**Q: I assumed the alts-brief skill in Claude for Financial Advisors would tell me which private fund to add and model what that does to the allocation. Is that right?**

No. The alts-brief skill does not recommend funds, does not forecast NAVs (net asset values) or IRRs (internal rates of return), and does not simulate allocation changes. Its job is to flag items in a client's alternative investments that need attention: cash needed for capital calls, the alts percentage compared with its target, concentration, unfunded concentration, and stale as-of data. It cites the source platform on every figure, so an advisor can see whether a number came from, say, iCapital or Orion Connect.